To let an external OIDC identity act as a service account on the Claude API, a request states which issuer to trust, which JWT conditions must hold, a rule name, the OAuth scope to grant, the target identity and the workspace. Those six pieces become these JSON keys:

```json
{"issuer_id": "fdis_...", "match": {"claims": {...}}, "name": "prod-deploy-pipeline", "oauth_scope": "workspace:developer", "target": {"service_account_id": "svac_...", "type": "service_account"}, "workspace_id": "wrkspc_..."}
```

With an OAuth token, `oauth_scope` can be `workspace:developer` or `workspace:inference`; other scopes may need a Console session. The body is sent to the beta Create Federation Rule endpoint, `POST /v1/organizations/federation_rules`.